Waiting on someone else's confirmation is the root cause of two month-end close bottlenecks. When departments have not yet confirmed their spend, accounts payable accruals run late, and the fix is to estimate accruals continuously and set cut-off deadlines. When a counterparty has not yet confirmed its side, intercompany work is delayed, and the fix is automated intercompany matching with stricter deadlines. Both diagnoses and both remedies come from the bottleneck table in the close-management skill of Anthropic's finance plugin.